A referee assessing the output of a math-proof siege run has one file and no access to the rest of the directory. Citations to `r*_q*` or `extra_q*` files, to `*.answer.md` results, to the verify report, to notes or to scripts are forbidden in that file for this reason. The judge sub-agent instead spells out each relied-on argument completely, rewriting material from worker files where necessary. This self-containment rule for `proof.md` comes from the FINALIZE BRIEF of the `/math-proof:siege` skill in the math-proof plugin for Claude Code.